A `claude -p` or Agent SDK resume can fail once and then succeed on the next attempt, running in the current directory with no isolation. This happens when Claude Code refuses the session's binding to its git worktree (isolated checkout) as unsafe and clears it before exit, as long as transcript writes aren't suppressed. Versions before v2.1.260 never wrote the clear, so each retry hit an identical failure. An interactive resume reports this refusal as `Did not re-enter`, and the non-interactive form is `Error: cannot resume into worktree <path>: ...This session was not started.`